**Q: If the custodian flags an urgent firm-level alert, `/pre-meeting` would put it in my client's prep doc since it's urgent, wouldn't it?**

No. The `/pre-meeting` skill in Claude for Financial Advisors reads only alerts tied to one of the household's accounts, and leaves out firm-level and master-account items even when urgent. It wants open alerts that need a reply or are marked urgent; one that needs no reply and isn't urgent stays out of the doc. Alerts belong to the custodian-only data, always read when the custodian is connected. That data also covers the household's accounts (masked account number, registration type, account title, date opened) and scheduled money movement: recurring and upcoming transfers with direction, amount, frequency, next date and status.